**What a Claude Code plugin manifest is, and when a plugin can do without one**

A Claude Code plugin describes itself in a file called the manifest. This is `plugin.json`, kept in the plugin's `.claude-plugin/` directory. The file has three jobs. It holds the plugin's metadata. It lists the `userConfig` values, which are the values Claude Code asks the user to supply. And it declares every component that is either written inline in the manifest or stored somewhere other than that component's default location.

A plugin does not need a manifest in order to load. When the file is absent, Claude Code looks through the standard layout, meaning the default places where each component's files go, and loads what it finds there. The plugin still needs a name, and Claude Code takes it from the marketplace entry. If the plugin is loaded with `--plugin-dir` instead, the directory name becomes the plugin name.

Four needs call for writing the file: the author wants metadata, a component sits outside its default directory, the plugin uses `userConfig`, or a component is defined inline.

The manifest's full path is `.claude-plugin/plugin.json`, relative to the plugin root, and it is the only plugin file that belongs in that directory. The `skills/`, `commands/`, and `hooks/` directories, along with every other plugin file, sit directly at the plugin root:

```text
deploy-tools/
  .claude-plugin/
    plugin.json
  skills/
  commands/
  hooks/
```